`max_concurrent_calls` set above 1 does not make a single session thread's calls overlap. On `EnvironmentWorker` (TypeScript: `maxConcurrentCalls`; Go: `MaxConcurrentCalls`), which serves self-hosted Claude Managed Agents environments (beta), the extra concurrency applies across different threads, while one thread's calls still run one at a time. Sessions with async tools are the exception. In those, the one-at-a-time rule covers only calls to the same built-in tool, and `write` and `edit` are counted as one tool.